**Hi! I'm going through our compliance export and keep seeing role grants marked "meeting_invitee", "meeting_owner" and "meeting_sender". What do those mean?**

They are values of `basis`, the field on a `role_assignment_granted` activity in the Claude Compliance API feed (`GET /v1/compliance/activities`) that gives the reason for an automatic grant. All three concern a project that holds a meeting's Claude Meetings notes. "meeting_invitee" marks a person who was invited to that meeting. "meeting_owner" marks the member the project was created for. "meeting_sender" marks the member whose request or Auto-join setting created such a project for someone else. Automatic grants logged before `basis` existed (September 2026) carry no value, so older records won't show these labels.